**Term explained: "dignity-driven AI" at the National Domestic Workers Alliance**

"Dignity-driven AI" is the phrase that leaders of the National Domestic Workers Alliance (NDWA) use for the approach behind Ask Aya, the organization's Claude-based AI support tool for domestic workers, launched in March 2026. In Anthropic's customer case study on NDWA, co-founder and president Ai-jen Poo stated its promise this way: "technology built with workers, governed by workers, and connected to the trusted support systems that help some of the most vulnerable workers in our economy build dignity, security, and voice."

Each of the three parts has a counterpart in how NDWA developed the tool.

- **Built with workers.** NDWA asked 1,000 workers what problem to solve and whether AI should be involved at all. Workers also chose the name and the logo.
- **Governed by workers.** Elected leadership councils represent nannies, cleaners, and home care workers, and an AI working group meets monthly with the product team.
- **Connected to trusted support systems.** Guardrails keep Ask Aya out of the unauthorized practice of law and sensitive immigration questions. It refers workers instead to attorneys, local affiliates, or NDWA's worker experience team.

The third part relates to how NDWA understands the tool's purpose. Helping with one negotiation is not the whole aim, because the organization sees Ask Aya as a door into something larger than any single negotiation, according to the case study. Poo acknowledged what a worker can gain on their own, saying "there is a level of empowerment that can be achieved individually and supported by technology." She then added that "there is a different level of impact that can be achieved in community."